Claude for Excel, the add-in that lets Claude read, edit, and build spreadsheets inside Excel, has a limitation that concerns the data in a workbook. It is not recommended for spreadsheet models containing highly sensitive or regulated data without proper controls. The recommendation is conditional: it applies when such data is present and the proper controls are missing.